**Q: I normally log the full error message in my catch blocks. Any reason not to in a TypeScript MCP tool that receives files from Claude?**

Yes. Log the error's type and leave out its text, because the text can hold a URL. Anthropic's sample for the experimental `io.modelcontextprotocol/files` extension, run with `@modelcontextprotocol/server` 2.4.0, sorts errors into two groups. A `ProtocolError` is rethrown. Any other error becomes a generic `complete` result with `isError: true`:

```ts
} catch (error) {
  if (error instanceof ProtocolError) throw error;
  // Log the error's type, not its text, which can hold a URL.
  return {
    resultType: "complete",
    isError: true,
    content: [{ type: "text", text: "The tool failed. It might have done part of its work." }]
  };
}
```

The upload URL and `requestState` also stay out of results and errors.